Lena maintains a search index of Model Context Protocol (MCP) servers. Her hourly job starts each window at the exact instant the last one ended, and she worries about updates landing right on that edge. Retried requests also leave repeated rows in her table.

Both concerns have a recommended answer for aggregators, the downstream services that copy data from the MCP Registry (in preview). When syncing incrementally through the `updated_since` parameter of `GET /v0.1/servers`, an aggregator should keep a small overlap between sync windows. Lena sets the timestamp slightly earlier than the end of her previous window.

Overlap means some records can arrive twice, so she also deduplicates by server name and version, treating that pair as the identity of a record. With the two measures combined, retries and timestamp boundaries do not lose updates.